**One control shared by key misuse and file leaks**

A script sends an agent's key to an outside host. A `bash` command posts a file to an outside host. Claude Managed Agents (beta) treats these as different risks with different control lists. Vault-stored credentials and approvals for risky actions address the misused credential, while the domain list of the `web_fetch` tool addresses data escaping over an open network. A single control is on both lists, and it is limited networking.